**Q: As I understand it, sysVI only gives the system label to the decoder, and the encoder sees just the counts. Is that how it works?**

That is not the architecture described in the scvi-tools skill of Anthropic's bio-research plugin. In its sysVI reference, both halves of the model are conditioned on system information, meaning information about the technology, study or lab behind the data. The encoder takes two inputs, the input counts and the system info, and maps them to a latent representation called z, which the reference labels as biological. The decoder then takes z, together with the system info a second time, and produces reconstructed counts. So in sysVI (System Variational Inference) system information enters at the encoder and again at the decoder, while the latent z between them represents biological variation.